`'error'` and `'off'` are the two log levels in the Anthropic TypeScript SDK that are quieter than the default, `'warn'`. The default shows warnings and errors, `'error'` narrows the output to errors alone, and `'off'` shows no log messages, although deprecation warnings can still appear at any level. In the other direction, `'info'` adds info messages to the warnings and errors, and `'debug'` adds debug messages on top of those.

```typescript
const client = new Anthropic({
  logLevel: "error" // errors only; the default is "warn"
});
```